# How to report a Claude Code session's usage under a claude.ai Project with `/project`

An organization's usage reports can group Claude Code usage under a claude.ai Project. The `/project` command chooses that Project from inside a running session.

**Before you start.** The command needs Claude Code v2.1.345 or later and feature-flag fetching. It is available on Enterprise plans, depending on your organization's data and compliance setup. The session must also be one that can send a Project: you signed in with your claude.ai account, Claude Code uses the Anthropic API directly, it isn't a cloud session, and `CLAUDE_CODE_ATTRIBUTION_HEADER` isn't `0`.

1. Give the command the Project's address or its ID:

   ```text
   /project https://claude.ai/project/4b1d7e2a-9c3f-4e8a-b6d1-2f5a7c9e0b13
   ```

2. Run `/project` with nothing after it to see the current Project.

3. Decide how long the choice should last. An unsaved Project applies until Claude Code restarts, unless a source with higher precedence names a Project. A background session keeps it across restarts on v2.1.347 or later. Before v2.1.347, moving the session to the background ended the Project's effect.

4. To reuse the Project in later sessions started in the same folder, save it from the terminal:

   ```text
   /project 4b1d7e2a-9c3f-4e8a-b6d1-2f5a7c9e0b13 --save
   ```

   Read the confirmation, because sessions in other folders of the repository can use the saved Project too, and the message says which ones do.

5. When the work ends, run `/project clear` to stop using the Project. A Project that you saved needs `/project clear --save`, run in the same folder.